"Prompting Claude Haiku 5.5" is Anthropic's prompting guide for Claude Haiku 5.5, organized around differences from Claude Haiku 4.5. It covers effort levels, search, JSON output with your own tools, early stopping in long agent prompts, verification on coding tasks, mid-turn user messages, system prompt adherence in chatbots, and safeguard refusals.